**I've debugged MCP servers for a while, and Subscribe always meant `resources/subscribe`. Now I can't find that method anywhere in my MCP Inspector traffic. Where did it go?**

Check which protocol era you negotiated; it appears as a badge on the **Protocol** tab's Messages header and in **Connection Info**. On a modern-era connection (MCP revision 2026-07-28), the same **Subscribe** button sends `subscriptions/listen` instead. `resources/subscribe` is what the button sends on legacy connections.

The `subscriptions/listen` request carries a filter with `resourceSubscriptions`, plus whichever `*ListChanged` opt-ins apply, such as `resourcesListChanged`. Confirmation also works differently: the subscription counts as confirmed when your server sends `notifications/subscriptions/acknowledged`. Those are the two messages to look for in a modern transcript.